**Found `BetaRefusalFallbackHandler` in a coworker's C# branch. What is it for, and what `using` does it need?**

It lives in the `Anthropic.Helpers` namespace of the Anthropic C# SDK. It provides refusal fallback, meaning another model serves a request that Claude declined, on platforms other than the Claude API and Claude Models on Google Cloud (Anthropic managed). Those two are the only platforms where the server-side `Fallbacks` request parameter is documented.

The handler is configured on the platform's client through `Handlers`, shown here on `AnthropicClient`:

```csharp
using Anthropic;
using Anthropic.Helpers;

var client = new AnthropicClient
{
    Handlers = [new BetaRefusalFallbackHandler { Fallbacks = [new("claude-opus-4-8")] }]
};
```

One exception to check in that branch: `claude-sonnet-5-5` requests that send `between_tools` can't use the handler.